The author of a Ruby podcast-notes generator keeps RBS signature files beside the code. One method takes a message and reads who said it and what was said. After the upgrade, the signatures describe a value that has neither attribute.

In v2 of the Claude API Ruby SDK (API version `2026-10-21`), a value typed `Anthropic::MessageParam` in RBS has no `role` or `content`. The type to write is the `Anthropic::Models::message_param` alias, which is now the union of the three role classes: `UserMessageParam`, `AssistantMessageParam` and `SystemMessageParam`. For beta messages the alias is `Anthropic::Models::Beta::beta_message_param`.

That alias changed meaning. It used to be the hash form of a message, so the author should also revisit any existing signature that used `message_param` to describe a hash.